To stop users of Claude Desktop on third-party (3P) from attaching any workspace folder at all, an administrator supplies an empty allowlist. Code sessions then don't start. What the agent keeps is its sandbox scratch space, where it can create files, and the files that the app holds for the user, including skills, live artifacts and memory notes. It cannot read or write the remaining filesystem, with one exception: programs running as the user, such as local MCP servers, plugin hooks and mods, still provide a route. The configuration for this is `allowedWorkspaceFolders` set to `[]`.